**Memo to a new teammate: your first Claude Managed Agents integration**

Welcome aboard. Your first ticket is a service that asks Claude to tidy up a test suite, and it runs on Claude Managed Agents, Anthropic's managed harness for autonomous agents.

Start with the status: the product is in beta, and requests to its endpoints need a beta header. The SDK and the `ant` CLI add it for you. In raw HTTP you send it yourself, unless the particular feature you are calling has its own header instructions:

```
anthropic-beta: managed-agents-2026-04-01
```

The work then falls into five steps, in this order:

1. **Create the agent.** This is the reusable definition, made up of the model, system prompt, tools, MCP servers and skills. Do it once and save the ID, because every later session points at that ID.
2. **Create the environment**, the configuration for where the agent runs.
3. **Start a session**, which references both the agent and the environment.
4. **Send the user message as an event and stream the responses.** Claude runs tools on its own from here, and the results reach you over server-sent events (SSE).
5. **Steer or interrupt** while the agent is working.

Step 5 deserves practice. Suppose the stream shows the agent editing fixtures as well as tests. You can send another user event, such as "leave the fixtures directory alone," to guide it as it continues. If the whole approach is wrong, interrupt it to change direction.

One habit to avoid: do not put step 1 inside the code path that handles each ticket. A new task calls for a new session, and the existing agent ID serves all of them.